**Decision guide: where does a secret go in Claude Managed Agents? (Ruby SDK)**

Managed Agents, under the Ruby SDK's beta namespace `client.beta`, has separate homes for MCP credentials and for GitHub repository tokens. Choose by what the secret unlocks.

**It authenticates to an MCP server.** Put it in a vault, the object that stores MCP credentials. The agent's `mcp_servers` entry stays free of auth, for example `{type: "url", name: "github", url: "https://api.githubcopilot.com/mcp/"}`. The session then receives `vault_ids: [vault.id]`.

**It authorizes a mounted GitHub repository.** Set it as `authorization_token` on that `github_repository` entry in the session's `resources:`. A session that both mounts a repository and uses the GitHub MCP server passes `vault_ids:` and `resources:` together in one `client.beta.sessions.create` call.

**It has been replaced by a new value.** The update call depends on where the secret lives:

| Secret | Method | Positional argument | Parent keyword |
|---|---|---|---|
| Vault credential | `client.beta.vaults.credentials.update` | credential ID | `vault_id:` |
| Repository token | `client.beta.sessions.resources.update` | resource ID | `session_id:` |

For an OAuth vault credential, send the new values in `auth:`, as in `{type: "mcp_oauth", access_token: "xoxp-new-...", expires_at: "2026-05-15T00:00:00Z", refresh: {refresh_token: "xoxe-1-new-..."}}`. For a repository, look up the resource ID with `client.beta.sessions.resources.list(session.id)` and send the new token as the keyword `authorization_token:`.

**The whole vault is to be archived.** Pass its ID to `client.beta.vaults.archive(vault.id)`.